Checking a Zoom Contact Center iOS integration before deep debugging can follow a fixed order. A developer confirms the integration surface, then the required credentials, then the lifecycle order, then how events and state are handled, and then cleanup and upgrade posture. Quick probes come next, followed by a fast decision tree and finally a list of documentation checkpoints. This sequence is the structure of the Contact Center iOS preflight runbook in the partner-built Zoom plugin for Claude, published in anthropics/knowledge-work-plugins.